Food-truck owners use an app that checks the weather before suggesting a parking spot. Its first version asked Claude to write the city in plain text and pulled it out with a regular expression. The developer wants checked arguments in a predictable place.

Strict tool use on the Claude API delivers them. After `"strict": true` is set on a `get_weather` tool definition, validated arguments come back in `tool_use` blocks, at `response.content[x].input`, where `x` is the block's position in the content. A request to `claude-opus-5-6` through the Python SDK about San Francisco yields a block such as:

```json
{
  "type": "tool_use",
  "name": "get_weather",
  "input": {
    "location": "San Francisco, CA"
  }
}
```

The app picks its function by `name` and passes `input` as the arguments. The `input` strictly follows the tool's `input_schema` when the stop reason is `tool_use`, so that check comes before the function runs.